**HIPAA status of Claude Managed Agents**

Claude Managed Agents is not eligible for HIPAA. The status covers every Managed Agents sub-feature, including memory stores in self-hosted sandboxes (beta). The data-handling status for HIPAA and for zero data retention (ZDR) applies to these endpoints:

- `/v1/agents`
- `/v1/sessions`
- `/v1/environments`

For ZDR the status is also not eligible, except for self-hosted Managed Agents under Legacy ZDR.